# Two ways to end a Zoom Probe SDK diagnostic, compared

The Comprehensive Network Diagnostic Pattern is a JavaScript example in the probe-sdk skill of the Zoom plugin, found at `partner-built/zoom-plugin` in Anthropic's knowledge-work-plugins GitHub repository. It exports two functions, and both act on the same object, created at the top of the file with `import { Prober } from "@zoom/probesdk"` and `const prober = new Prober()`.

| | `runComprehensiveDiagnostic()` | `stopEarlyAndCollect()` |
|---|---|---|
| Purpose | Runs the diagnostic and gathers its output | Ends a diagnostic early and keeps its results |
| Awaited call | `prober.startToDiagnose(...)` | `prober.stopToDiagnose()` |
| Calls `prober.cleanup()` | No | Yes, after the stop call |
| Returns | `{ report, statsHistory }` | `partial` |

**The full run.** `runComprehensiveDiagnostic()` gathers data in two parts. Each `stats` object that reaches the `startToDiagnose` callback is appended to an array named `statsHistory`, and the function hands that array back alongside the final `report`.

```javascript
const report = await prober.startToDiagnose(jsUrl, wasmUrl, config, (stats) => {
  statsHistory.push(stats);
});
```

**The early stop.** `stopEarlyAndCollect()` follows a fixed order. It first waits for `stopToDiagnose()` to produce a partial result, next calls `cleanup()`, and finally returns that partial result to the caller.

```javascript
export async function stopEarlyAndCollect() {
  const partial = await prober.stopToDiagnose();
  prober.cleanup();
  return partial;
}
```

**Reading the final report.** The pattern's notes add advice about the report from the full run: its fields should be wrapped behind an adapter layer, meaning a piece of the application's own code that sits between the report and whatever consumes it. The reason the notes give is version drift.